### Mapping out error handlers for linked billing

**Asked by a newcomer:** I'm sketching my first linked billing integration on Claude Platform OAuth (beta). Which systems can send me errors, and where do I listen for them?

**Answer:** Plan for two phases. During linking, errors come from `auth.claude.com`, and your app sees them either on its redirect URI or in the response to the code exchange. During billing, errors come from the Claude API.

Linking exists to create a connection, which is the record that ties a customer's Claude organization to one of your user profiles. Whenever a linking error arrives, whichever of the two routes it took, that attempt made no connection. Your handler can record the attempt as unsuccessful.